**Questions and answers: who approves actions in Claude Code?**

*Where does permission checking come from?*
It comes from the harness. An agentic harness is the combination of tools, context management and execution environment that makes a language model into a capable coding agent. Claude Code is that harness, and Claude is the model running inside it. Permission gating is one of the things Claude Code supplies, together with file access, shell execution, memory loading and the loop that chains actions together.

*What changes in auto mode?*
The reviewer changes. Auto mode is a permission mode in which a classifier model reviews actions instead of you, and as a result Claude Code runs most actions without asking.

*What does the classifier check for?*
It looks for three things: scope escalation, untrusted infrastructure and prompt injection. Actions that it judges risky are blocked.

*Will Claude Code ever still ask me?*
Yes. If an action matches one of your explicit ask rules, Claude Code asks you before it proceeds, even in auto mode.

*I never selected auto mode. Why did my session start in it?*
It may be the built-in starting permission mode for your setup. In Claude Code v2.1.283 or later, interactive terminal sessions and VS Code sessions have auto mode as their built-in starting mode.

*A colleague on an older version starts in a different mode. Why?*
Before v2.1.283 the plan matters. On those earlier versions, auto mode is the built-in starting permission mode only on Pro, Max, Ultra and Team plans.